A workspace can override a limiter type for which the Claude organization has configured nothing, and the Rate Limits API marks that case with `null` where the organization's number would otherwise be. The field is `org_limit`, present on each limiter in the default, overrides-only workspace response next to `"source": {"type": "workspace"}`. Neither field exists on the organization endpoint, whose limits hold just `type` and `value`, so code that compares the two levels should handle a `null` in `org_limit`.